Someone at a piano-lesson marketplace is writing a runbook entry titled "Claude stopped sending traces and the Console says the export is off." The draft has one line: turn it back on and hope.

A better entry follows the recovery steps for a disabled OpenTelemetry destination, the OTLP endpoint setting that receives spans from the Claude API:

1. Fix the cause. Hovering over **Disabled** in the **Delivery** column shows the reason.
2. On https://platform.claude.com/settings/opentelemetry, with the **Workspace** filter showing **All**, click the destination.
3. Click **Send test** to confirm the fix.
4. Click **Enable**.

Export starts again within about a minute. The same delay applies in the other direction: after you disable or delete a destination, deliveries stop within about a minute. The runbook should also note that spans dropped during the disabled period aren't sent afterward.